**Release job rejected with `cmek_key_network_blocked`. Is our package bad?**

*Same build steps as last week. Now publishing to Claude Enterprise through the Plugins API gives `400`. I've rebuilt it twice.*

Rebuilding won't change the result, because that code is about your organization's customer-managed encryption key being unavailable. A version's files and five of its fields are encrypted with that key. While it is unavailable, both publishing calls return `400` with `cmek_key_network_blocked` or `cmek_key_disabled`:

```
POST /v1/organizations/plugins
POST /v1/organizations/plugins/{plugin_id}/versions
```

A later step that changes the served version is refused the same way, and any of these calls can return `503` instead. Get the encryption key restored, which removes the block, then rerun the job.